An archive script at a regional newspaper copies the records of its Claude message batches (groups of requests submitted for batch processing) into a local database. The developer wants one database commit per fetched chunk, finished before the next chunk is requested.

Manual pagination in the Anthropic Java SDK gives that control. `items()` exposes the entries on the current page, `hasNextPage()` reports whether another page exists, and the following page is requested only when the code calls `nextPage()`.

```java
import com.anthropic.models.messages.batches.BatchListPage;
import com.anthropic.models.messages.batches.MessageBatch;

BatchListPage page = client.messages().batches().list();
while (true) {
    for (MessageBatch batch : page.items()) {
        // insert a row for this batch
    }
    // commit the rows for this page

    if (!page.hasNextPage()) {
        break;
    }

    page = page.nextPage();
}
```

The `hasNextPage()` check comes after the items are processed, so the last page is handled before the loop ends.